A C# developer at a point-of-sale vendor hides Claude's reasoning from the interface and concludes that unseen reasoning takes no room. The output limit for the team's Claude Opus 5.6 coding agent was set accordingly small.

On Claude Opus 5.6, thinking counts toward `max_tokens` even when its content isn't returned. The field is named `MaxTokens` in the C# and Go SDKs and `maxTokens` in Java and PHP. The limit has to leave room for thinking as well as the answer.

Recommended values depend on the work. For agentic coding, use 128,000 tokens, which is the model's maximum. For other work with the effort parameter (the control for how many tokens Claude spends) at `xhigh` or `max`, start at 64,000. Limits of this size call for streaming the response. This agent writes code, so `MaxTokens` becomes 128,000 with streaming.